Diego, a QA tester, is building test fixtures for code that talks to Anthropic's organization endpoints. He needs to know every valid form of the parameter that expresses on or off, so that his tests cover each one.

The Claude API's Compliance Settings define this as `ComplianceSettingsStateParam`, which has two variants. The first is `ComplianceSettingsStateEnabledParam`, an object whose `type` is `"enabled"`:

```json
{"type": "enabled"}
```

The second is `ComplianceSettingsStateDisabledParam`, an object whose `type` is `"disabled"`:

```json
{"type": "disabled"}
```

Because `ComplianceSettingsStateParam` is either one or the other, Diego writes two fixtures, one per variant. Each is an object carrying a `type` field, so he writes `{"type": "disabled"}` rather than a bare string or a boolean.